**List Service Account Workspace Members leaves out the implicit default-workspace membership**

List Service Account Workspace Members is the Claude API endpoint `GET /v1/organizations/workspaces/{workspace_id}/service_accounts`, which lists the service accounts that are members of a workspace. Its list does not include the implicit default-workspace membership. A script that reads the `data` array from this endpoint will therefore not find that implicit membership among the entries.